**`simple_classify`**

`simple_classify` is the first Claude-based classifier in the Claude Cookbook guide "Classification with Claude". The Python function takes an insurance support ticket and returns a category label from Claude Haiku 5.5. It demonstrates three prompt engineering techniques. The first is a structured prompt template that presents the category definitions and the ticket in XML. The second is controlled output: the label is requested between `<category>` tags, and a stop sequence (a string at which Claude stops generating) ends the reply after the label. The third is default sampling, since Claude Haiku 5.5 does not accept `temperature`, `top_p`, or `top_k`.